On 2026-04-21, a team hoping for a shared sidecar runtime for Model Context Protocol (MCP) interceptors, or a CLI client to invoke and test them, would have found both at the Ideating stage. Work was further along elsewhere: Go SDK and C# SDK reference implementations were In Progress, as were samples covering PII redaction, schema validation, and audit logging. These statuses came from the active work items in the MCP Interceptors Working Group charter.